# Rollout note: Claude Docs for Team and Enterprise owners

Claude Docs lets members write and share documents with Claude. This note covers what Owners and Primary Owners on Team and Enterprise plans control, and two limits that affect organizations.

**The on/off control.** Owners turn Claude Docs on or off in Organization settings > Artifacts. Enterprise plans add a narrower choice: owners can use custom roles to limit Claude Docs to specific groups. It's on by default, with one timing difference: on Enterprise plans it turns on by default on October 15, 2026, and owners can turn it on before that date from the same settings page.

**How far members can share.** Members on Team and Enterprise plans can invite specific people or a group to a doc, or share it with the whole organization. Sharing beyond the organization is possible only when an Owner allows it. Email invitations are off by default on Enterprise plans.

**Compliance API coverage.** What happens inside a doc, such as edits and comments, isn't recorded in the Compliance API yet, so those records won't include in-doc activity.

**Zero data retention (ZDR) for Claude Code.** In an organization that has ZDR for Claude Code, availability of Claude Docs depends on where members work:

- In chat and Cowork, Claude Docs is available, and it isn't covered by zero data retention.
- In Claude Code, Claude Docs isn't available.

The Artifacts admin guide for Team and Enterprise plans goes further on these controls and also covers offboarding and the Compliance API.